**Q: I want to set up my first Managed Agent but don't even know which decisions I need to make. Can Claude just ask me?**

It can. The `claude-api` skill includes an onboarding flow for Claude Managed Agents, the beta, Anthropic-hosted surface for server-managed stateful agents. Start it with:

```text
/claude-api managed-agents-onboard
```

The flow is interview-driven: Claude asks questions, and your answers guide the walkthrough for setting up a new Managed Agent. The `claude-api` skill comes bundled with Claude Code, and you can install it from the Anthropic skills repository in other environments that support Agent Skills.